Tribe AI built a public Socratic coaching app for one of the largest privately held companies in America. The client has a deeply codified set of operating principles that govern its decisions, and a full team of coaches had taught that judgment individually. Tribe codified the judgment in the app. In Anthropic's case study, CEO Jaclyn Rice Nelson added, "Now we're using Claude to bring that judgment into where work gets done every day, for every employee."